**Q: I'm an admin and I've been hunting through the Claude Tag settings for a log of what everyone has been asking Claude. Where is it?**

There isn't one. Claude Tag, which is Claude working inside your team's Slack channels, has no page that shows admins the individual messages people send Claude. That holds both in Slack and in your organization's Claude Tag admin settings.

The admin-facing pages cover other things. The analytics page at https://claude.ai/analytics/claude-tag reports spend by channel and by kind of work. The **Activity** page, available to Owners, lists scheduled work, memory files, and network events.

Conversation content is still readable elsewhere. Any member of a channel can open the threads where Claude works, and Enterprise organizations with the Compliance API enabled can read session transcripts through that API.